**Conversations that end with your own assistant text**

Does your Claude API request finish with an assistant turn that your code wrote, such as the first few words of an answer for the model to continue? That pattern needs replacing before you adopt newer models, because support for it ends beginning with Claude 4.6 models and Claude Mythos Preview. The restriction concerns the final assistant turn of the conversation. The technique is called a prefilled response, and prompts built around it must migrate to other approaches.